**Distances of 0.27, 0.33 and 0.94 in a lexical search**

Three sections appeared in the output for the question "What happened with INC-2023-Q4-011?" in Claude Academy's "Building with the Claude API" course. Methodology trailed with a distance of 0.94. Ahead of it were Cybersecurity Analysis (0.33) and Software Engineering (about 0.27), the two sections prioritized because the incident ID actually appears in them. The algorithm that produced this ordering was BM25 (Best Match 25), which favors sections holding rare search terms.